An elevator maintenance firm lets Claude pull service histories from an in-house tool. Its engineer figures that last year's root certificate lapsed months ago, so it can't be in the way of adding a fresh one tonight.

It can be. A Claude Enterprise MCP tunnel holds at most two certificate authorities (CAs), and an expired CA occupies a slot until it is revoked. Before the replacement, an Owner or Primary Owner opens the tunnel's page from **Organization settings > Tunnels** (https://claude.ai/admin-settings/tunnels) in claude.ai and looks at **Certificates**. Two entries that aren't revoked, expired or not, mean the tunnel is full, and room generally has to be made first.

Order matters if setup created the CA. That procedure deletes the stored CA, which is irreversible, so the engineer must not delete it until the tunnel has room for a new one.